**Why an MCP task resumes after asking for input**

Work that probably takes a long time, holds state and costs more to compute is a poor candidate for being ended just because one piece of information is missing. For that reason, an MCP (Model Context Protocol) server handling a Task does not terminate the tool call, or whichever operation was requested, when it asks the client for input. It picks the work up again after the answer arrives. SEP-2322, the Multi Round-Trip Requests proposal from 2026-02-03, calls this Task-based design the persistent tool workflow. The SEP is a Final, historical document, and the current specification takes precedence over it.